**`mcp_server_url` compared with `token_endpoint` (Claude Managed Agents vaults, Ruby)**

`mcp_server_url` and `token_endpoint` both hold URLs in an `mcp_oauth` credential, the OAuth credential type of a Claude Managed Agents vault (beta), but they point at different services. `mcp_server_url` is the MCP server and is a direct key of `auth`. `token_endpoint` is the OAuth token endpoint and is a key of the nested `refresh` hash. This Ruby excerpt omits the other keys to show the two positions.

```ruby
auth = {
  type: "mcp_oauth",
  mcp_server_url: "https://mcp.slack.com/mcp",
  # ...
  refresh: {
    token_endpoint: "https://slack.com/api/oauth.v2.access"
    # ...
  }
}
```